A developer building a tutoring app wants the assistant to recall, a week later, which algebra topics a student struggled with. So far she has pasted old notes into every prompt by hand. The memory tool on Claude Platform fits this goal, because Claude stores what it learns in files and reads them back in later conversations.

Setup takes two steps. First, she adds the tool's entry to the `tools` array of her request:

```json
{"type": "memory_20250818", "name": "memory"}
```

Second, she implements a handler in her own application for each memory command. The tool is client-side, so Claude only requests file operations and her code runs them. The handler must reject any path outside `/memories`, a safeguard called path traversal protection. The memory tool is available on all Claude 4 and later models.